**Q: We restricted `allowedProviders` to our gateway, so nothing from Claude Code talks to Anthropic directly anymore, correct?**

Not quite. Setting `allowedProviders` to `["customEndpoint"]` in managed settings, with the gateway's `ANTHROPIC_BASE_URL` in the `env` block, keeps local sessions' model requests on the LLM gateway (Claude Code v2.1.285 or later). Other traffic can still go directly to Anthropic, for example:

- **Cloud sessions**, if a developer has a claude.ai login.
- **Voice dictation audio**, if a developer has a claude.ai login and no gateway credential.
- **Version checks and telemetry**, unless you turn off nonessential traffic.

These are examples and not a complete list. Dictation audio depends on both conditions together, while cloud sessions depend only on the claude.ai login.